Estimating what a Claude API workload will cost requires the current rates: the price of a million input tokens and the price of a million output tokens. Both are published in the Claude Platform docs on platform.claude.com. To read today's values, fetch `https://platform.claude.com/docs/en/about-claude/pricing.md`, which is the Pricing page.